Two values can state when an exchanged model gateway token expires: `expires_in` in the token endpoint's response, and the `exp` claim inside the token. A self-hosted Claude Managed Agents server using the `oauth_exchange` credential supplier takes whichever comes sooner unless told otherwise. To rely on the `exp` claim alone, change `inference.credentials.exchange.expiry` from its default `expires_in` to `jwt_exp`.

```yaml
inference:
  credentials:
    exchange:
      expiry: jwt_exp
```